A computer science student, Aiko, built her first weather tool server, edited the app's settings file, and opened Claude for Desktop. Her server is nowhere to be seen.

When a Model Context Protocol (MCP) server fails to appear in Claude for Desktop, there are three checks to make:

1. Inspect the syntax of `claude_desktop_config.json`, the file whose `mcpServers` key lists the servers.
2. Confirm that the path to the project is absolute. A relative path is not acceptable here; for a Kotlin server on macOS or Linux it looks like `/ABSOLUTE/PATH/TO/PARENT/FOLDER/weather/build/libs/weather-all.jar`.
3. Restart Claude for Desktop completely. The app must be fully quit, since closing its window leaves it running and the configuration changes unapplied.

The app's MCP interface elements show up only once at least one server is properly configured.